**Who decides a paused tool call, and what to answer when nobody is watching**

With no one watching a Claude Managed Agents run, a Ruby program should answer a paused tool call with `"deny"`. Answering `"allow"` to every paused call is never right. The choice belongs to developer-written logic, which may prompt a human or evaluate a rule of your own, and which can live in a helper such as `approve(event)`. The verdict reaches the session as a `user.tool_confirmation` sent through the Ruby SDK's beta API.

```ruby
result = approve(event) ? "allow" : "deny" # your code; "deny" when unattended

client.beta.sessions.events.send_(
  session.id,
  events: [{type: "user.tool_confirmation", tool_use_id: event.id, result: result}]
)
```